A pottery-glaze calculator's developer borrows the office Mac to host her agent and discovers that it has no `/mnt` folder and won't let her make one. The agent's saved recipes are supposed to appear under that path.

Claude Managed Agents (beta) keeps such memories in memory stores, and a self-hosted worker needs a writable `/mnt/memory` to download them into. The macOS root volume is read-only, so the real directory goes on the writable data volume and `/mnt` becomes a pointer to it:

1. Create the `memory` directory at `/System/Volumes/Data/mnt/memory`, owned by the worker's user.
2. Add a line to `/etc/synthetic.conf` so that macOS creates `/mnt` as a symbolic link to `/System/Volumes/Data/mnt`.

She needs administrator rights on the Mac for these steps. Without the setup, the worker can't create a store's directory and fails the work item.